A grandparent asks an application on Claude Sonnet 5.5 about an over-the-counter medicine for a grandchild and mentions no age and no weight. The first reply requests both details. Later, with the product's label available, the answer contains the dose listed for that child and passes on the label's direction to ask a doctor if one is there. The application behaves this way because its system prompt holds a medication dosing block, Anthropic's `<medical_guidance>` text, and the blocks for other models such as Claude Haiku 4.5 and Claude Sonnet 4.6 ask for the same.